**Decision guide: a Claude Messages API stream stopped early**

The right recovery depends on what the request asked for and which model served it. Check these questions before retrying.

*Did the request use structured outputs or strict tools?* If such a stream is interrupted, the partial output is not a base to build on. Throw it away and send the request again.

*Did the request enable Resumable Messages?* This beta feature has separate steps for two situations:

- The stream hit `max_tokens` or the server timeout. It finishes with a stop reason, and you look in the `message_delta` event for a resumption token. When one is present, you can resume the stream. The server timeout sometimes produces a `timeout_error` instead.
- The stream failed on a request that itself carried a resumption token. Repeat that request, reusing the identical token.

*Is it an ordinary interruption, such as a network failure?* Save what arrived, then build a continuation request. Where the saved output goes depends on the model:

| Model | Placement of the partial response |
| --- | --- |
| Claude 4.6 and later | Inside a user message that also tells the model to continue |
| Claude 4.5 and earlier | At the start of a new assistant message |

After sending the continuation request, stream the remainder of the response as usual.